The example workflow instruction in Anthropic's CLAUDE.md guide (November 25, 2025) is a template for a project's CLAUDE.md file, with letters standing in for real locations and components. It tells Claude Code that before modifying code in the listed locations, it should consider the effect on other named parts, construct an implementation plan, and develop a test plan that validates specified functions:

```
1) Before modifying code in the following locations: X, Y, Z
	- Consider how it might affect A, B, C
	- Construct an implementation plan
	- Develop a test plan that will validate the following functions...
```